Step 6 of replacing a Claude Enterprise MCP tunnel marked "This is a beta tunnel" is archiving the old tunnel, and it is permanent. The Owner opens the tunnel that has the old domain and selects **Archive** from its three-dot menu. Nothing has to be revoked on it beforehand, because the old tunnel has no connect tokens or setup tokens.